What is measured, when it is measured and, where applicable, how it will be adjudicated: a well-defined endpoint states all three briefly and exactly. The measure may be a laboratory test, a clinical assessment of disease status, a psychological assessment, a patient-reported outcome, a behavior or a health outcome. The timing is the visit or time point for recording data or obtaining samples. These expectations for endpoint definitions come from the FDA clinical protocol template that the clinical-trial-protocol skill uses in the anthropics/healthcare repository.